Marcus is a release engineer who suspects the afternoon deploy caused a spike in errors. He would like @Claude to undo it, but he worries that a terse Slack message could set off the wrong change. The claude-tag-oncall plugin covers this through its `incident-investigate` skill, which accepts requests for an action as well as questions. According to the plugin's README, when someone asks for an action such as "@Claude roll it back", the skill restates the action and waits for that person to confirm. Marcus posts those words in the incident channel, reads Claude's restatement of what it would do, and checks that it matches what he meant. The action waits on his confirmation, and the skill carries out the fixes a person confirms.